Real-time analysis of hiring and exit patterns, sentiment analysis of company reviews and anomaly detection in workforce trends all run in one company's Claude-based system. So do multilingual data processing and translation, automated report generation, and title classification across industries that preserves context. Anthropic's case study lists these six functions for the Organizational Decision Intelligence platform that Aura Intelligence built with Claude in Amazon Bedrock.